Detaching a workspace from a service account takes two IDs, and the Anthropic Python SDK treats them differently: the workspace ID goes in positionally, while the service account ID has to be passed by keyword as `service_account_id`. The request is a DELETE to /v1/organizations/service_accounts/{service_account_id}/workspaces/{workspace_id}, and the result is a `WorkspaceRemoveResponse`. The method that does this is `remove` on `client.organization.service_accounts.workspaces`.

```python
# client is the SDK client
sa_workspaces = client.organization.service_accounts.workspaces
sa_workspaces.remove(workspace_id, service_account_id=service_account_id)
```